**Closing out a job when there's no output left**

*My async tool sent its final log lines to Claude in a `"running"` update, and then the process exited cleanly. What do I send on the Messages API now, if anything?*

Send a final result. The call's latest result still says `running`, so end it with short `content`:

```json
{
  "type": "tool_result",
  "tool_use_id": "toolu_01",
  "content": "Job 12 has finished."
}
```

A final result doesn't need a `status`, and you don't repeat the log lines. The API also accepts a `completed` result with no `content`, but Claude might then call `wait`, its tool for pausing until a result arrives, expecting more output. The short sentence is the better choice. After the final result, send nothing more for that call.